Eight differentiation rules govern how Claude is told to adapt a science lesson into tiered versions for students below, at and above proficiency level, and every differentiated lesson is subject to all of them. The rules live in a pedagogy reference that the `k12-lesson-differentiation` skill loads only when science is the subject. In the anthropics/k12-teacher-skills repository on GitHub, that reference is found at `plugin/skills/k12-lesson-differentiation/references/science.md`.